**Briefing: proactive loops in Claude Code**

*Background.* Proactive loops are the fourth of four loop types, after turn-based, goal-based and time-based, in Delba de Oliveira and Michael Segner's article "Loop engineering: Getting started with loops" (June 30, 2026), which gives the Claude Code team's definitions and guidance on when to use each.

*Trigger and stop.* An event or a schedule starts a proactive loop, with no human present in real time. Stopping works at two levels: each task exits when its goal is met, while the routine itself keeps running until someone turns it off.

*Suitable work.* The team recommends this type for recurring streams of well-defined work. Its examples are bug reports, issue triage, migrations and dependency upgrades.

*Components.* A proactive loop is composed from several Claude Code features. For handling incoming feedback, the team listed four pieces:

1. `/schedule` runs a routine that checks for new reports.
2. `/goal` defines what done looks like, and skills document how to verify it.
3. Dynamic workflows orchestrate agents that triage each report, fix it, and review the fix.
4. Auto mode lets the routine run without stopping to ask for permission.

*Availability.* Both `/schedule` and dynamic workflows were marked as research preview at publication.

*Usage.* To manage consumption, the team suggests routing routines to smaller, faster models and using the most capable model for judgment calls.